Priya builds a Model Context Protocol (MCP) server for a video studio. One tool renders long clips, and halfway through a render it sometimes needs the editor to pick an output option. She wants a standard way for the server to say "I can't finish until someone answers."

MCP proposal SEP-2322, Multi Round-Trip Requests (created 2026-02-03, Final status), covers this with its persistent tool workflow. The workflow is built on MCP Tasks, which already have a way to show that more information is needed. Her server sets the task's status to `input_required`, which tells the client that processing cannot complete without further input.

Priya should keep one caveat in mind. SEP-2322 is preserved as a historical record of the design as accepted and does not reflect later protocol changes. The current MCP specification and its changelog hold the authoritative requirements.